Rafael, a restaurant owner, attached the wrong supplier file while chatting with Claude for Excel. He wants to tidy up the conversation list, and he assumes that wiping it will also remove the attachment everywhere.

The Claude for Microsoft 365 add-ins store chat history locally in the browser, and Rafael can clear it from Settings at any time. That action removes only the copy in his browser. It does not delete the messages or attached files that Anthropic keeps, because the add-ins for Excel, PowerPoint, Word, and Outlook also send conversations to Anthropic. The copy on Anthropic's backend follows its own schedule: inputs and outputs are deleted within 30 days of receipt or generation, except in cases outlined in Anthropic's privacy article "How long do you store my organization's data?". Clearing from Settings tidies his list and leaves that schedule unchanged.